pdftk is a command-line PDF tool that Anthropic's pdf skill, in the anthropics/skills GitHub repository, lists with the condition "if available". The skill shows it doing three jobs: merging files with `cat`, splitting a file with `burst`, and rotating with `rotate 1east`.

```bash
# Merge
pdftk file1.pdf file2.pdf cat output merged.pdf

# Split
pdftk input.pdf burst

# Rotate
pdftk input.pdf rotate 1east output rotated.pdf
```